**If the opening user prompt appears in every request of my tool loop, am I paying for it out of the task budget each time?**

You aren't. A Claude task budget, the advisory token allowance for one agentic loop, counts what Claude sees rather than what your payload contains, so resent history is counted once.

Anthropic's security-audit example has three requests in one loop. The client sends the original user message three times and Claude's first assistant message, its thinking plus a `bash` call, twice. Each is deducted a single time. Later requests spend budget only on new tool results and on the tokens Claude generates. Task budgets are in beta, require the `task-budgets-2026-03-13` header, and work on supported models such as `claude-opus-5-6`.